**Retrospective: the spending cap that could not be added later**

*What happened.* A team using the Claude Managed Agents beta (`anthropic-beta: managed-agents-2026-04-01`) created a long refactoring session, which is one run of a stored agent, and left out `budget`. Later they tried to attach a cap through a session update and found no way to do so.

*Cause.* On a session, `budget` is optional but create-only. Session update can change a budget or remove it; adding one is never possible that way.

*A second slip.* The draft of the replacement request used `"amount": "25"` in the belief that it meant dollars. The amount is an integer string in minor units, so `"25"` is 25 cents. The corrected fragment sets a hard $25.00 cap on list-priced spend, in `USD`, the sole supported currency:

```json
"budget": {
  "type": "limit",
  "max_list_cost": { "amount": "2500", "currency": "USD" }
}
```

*Why the team's scheduled job was easier to fix.* That job is a deployment, a resource that fires sessions on a schedule. CreateDeployment supports optional session configuration, including `resources`, `vault_ids` and `budget`, in the same manner as CreateSession. The rules for changing the budget are looser, though: a deployment without one can be given one, and a cleared one can be set again. The deployment's budget is copied onto each session it fires.

*Actions taken.*
- Directly created sessions now send `budget` in the create call whenever a cap might be wanted.
- Amounts are converted to cents and sent as strings.
- The deployment received a budget.